**Agents get archived on destroy, so my skills and vaults will be archived the same way, right?**

They won't. In the Anthropic Terraform provider, these Claude Managed Agents resources are deleted by `terraform destroy`, not archived:

- `anthropic_beta_environment`: the environment is deleted.
- `anthropic_beta_vault`: the vault is deleted.
- `anthropic_beta_vault_credential`: the credential is deleted.
- `anthropic_beta_memory`: the memory document is deleted.
- `anthropic_skill`: the skill is deleted with all of its versions.
- `anthropic_beta_memory_store`: the store is deleted, unless it's archived.

Permanent archiving is what happens to `anthropic_beta_agent` and `anthropic_beta_deployment`. Types with `beta_` in the name call beta APIs. Some resources also have deletion protection, on by default, and while it's on, `terraform destroy` stops with an error instead.